**Claude Desktop on 3P configuration keys in Code sessions**

Claude Desktop on third-party (3P) configuration keys reach Code, the embedded Claude Code interface, through translation. When the app starts a Code session, it converts the keys into the equivalent Claude Code settings and passes them to that session. An administrator configures one profile, and both the Claude tab and the Code tab honor it. Each key arrives either as always applied or as managed policy, and Claude Code's own managed settings can replace the managed policy kind.